**How to handle Zoom RTMS webhooks in the Zoom plugin's manual example**

These steps follow the manual WebSocket example in the RTMS skill of the Zoom plugin for Claude (anthropics/knowledge-work-plugins). RTMS is Zoom's WebSocket protocol for media data such as audio and transcripts, and webhook events announce when a stream begins and ends.

1. Set `ZOOM_CLIENT_ID`, `ZOOM_CLIENT_SECRET` and `ZOOM_SECRET_TOKEN` in the environment. The JavaScript server uses `express`, `ws` and `crypto`, and it listens on `PORT`, or on 3000 when that is unset.

2. Return a 200 response immediately, before any processing. The example labels this as critical and makes `res.status(200).send()` the first statement of its `/webhook` handler.

3. Answer the `endpoint.url_validation` challenge. The example hashes `payload.plainToken` with HMAC-SHA256, keyed with the secret token, and returns the plain token together with the hex digest:

```javascript
const hash = crypto
  .createHmac('sha256', SECRET_TOKEN)
  .update(payload.plainToken)
  .digest('hex');
return res.json({ 
  plainToken: payload.plainToken, 
  encryptedToken: hash 
});
```

4. Recognize the start and stop events for all three products. The `session.` names belong to Video SDK.

```javascript
const RTMS_EVENTS = ['meeting.rtms_started', 'webinar.rtms_started', 'session.rtms_started'];
const RTMS_STOP_EVENTS = ['meeting.rtms_stopped', 'webinar.rtms_stopped', 'session.rtms_stopped'];
```

5. On a start event, pass `payload.object` to the start handler, which reads `rtms_stream_id` and `server_urls` from it.

6. Check for duplicates before connecting. If the `rtms_stream_id` is already in the `activeSessions` map, the example logs a message and ignores the event. Otherwise it records the stream and opens the signaling WebSocket, which is the RTMS control connection, at `server_urls`.